**Q: Old subagent worktrees are piling up in a repo my `claude -p` scripts touch. Didn't Claude Code clean those up?**

It depends on trust now. Claude Code 2.1.359 (January 5, 2027) changed `-p` sessions so that they leave old subagent worktrees in place in an untrusted repository. That applies when the session reaches the repository with `cd`, or opens it without `project` or `local` in `--setting-sources`. In those cases the leftover git worktrees from subagents are not removed. If the repository is your own, trust it, and cleanup of old subagent worktrees comes back.